Hosted on Azure carries the recommendation for most workloads on Claude in Microsoft Foundry. It is the hosting option where Anthropic's service runs on Azure infrastructure, and it supports two deployment types, Global Standard and US Data Zone Standard. Its limit is the model list: only some Opus, Sonnet, and Haiku models are offered there, so a developer should confirm that the intended Claude model is among them before choosing it.